A consultant has finished an engagement and wonders what to remove from the spreadsheet chat he set up. In the assistant-ui × Claude Managed Agents quickstart (anthropics/claude-quickstarts), the agent and environment are durable and reused, so the default advice is to keep them. Sessions are cheap: archive them from the sidebar or leave them.

For a full teardown, archive both resources using the IDs that `jq` reads from `claude-lock.json`, then delete that file:

```bash
ant beta:agents archive --agent-id "$(jq -r '.resources["./agents/spreadsheet-analyst.md"].id' claude-lock.json)"
ant beta:environments archive --environment-id "$(jq -r '.resources["./environments/spreadsheet-analyst.yaml"].id' claude-lock.json)"
rm claude-lock.json   # so the next `ant apply` creates fresh ones
```

Removing the lock file comes last, and it lets the next `ant apply` create a fresh agent and environment.